# Questions teams ask about Claude Whiteboards

**What kind of thing is a whiteboard?**
It is an artifact shared by you, your team, and Claude. People talk, type, or sketch, and Claude draws what they describe with shapes, arrows, and sections, building diagrams, flows, and groups. Claude Whiteboards is in beta on Pro, Max, Ultra, Team, and Enterprise plans.

**Where does a board go after I create it?**
The Artifacts tab holds every whiteboard you create.

**Do teammates have to take turns?**
No. Everyone on a board works on it live, and each person can rearrange what's there.

**How can I tell which part a colleague means?**
Follow that teammate around the board, and you see what they're looking at.

**Can someone dictate in a language other than English?**
Yes. Besides English, dictation works in Amharic, Chinese (Simplified), Czech, Danish, Dutch, French, German, Greek, Hebrew, Hindi, Indonesian, Italian, Japanese, Korean, Norwegian, Polish, Portuguese, Russian, Spanish, Swahili, Swedish, Thai, Turkish, and Ukrainian.

**Which setting decides the dictation language?**
Dictation follows the language of the browser, so a teammate whose browser is set to Polish dictates in Polish.

**Will Claude pull in context from our connected apps?**
Not at launch. One limitation of the beta is that Claude works from the board's contents and doesn't use context from connected apps. Anything Claude should consider needs to be on the board.